**When broken attempts drag down the average**

The newest version of a subtitle-translation tool on the Claude API looks much worse than the last, until the developer notices that a home-made script scored every crashed or cut-off attempt as zero. A custom results page for an eval hillclimb, built in addition to `report.html` to compare variants across rounds, keeps those attempts out of the averages. Errored and truncated attempts are counted beside the means and never included in them. Means are taken the report builder's way: per case over the reps (repeated attempts) whose status is ok, then over cases, so the page agrees with `report.html`. The counts are computed from the run files, which include `errors.jsonl`, and the failures stay visible next to the score.